Elena, the technical founder of a fitness streaming startup, is weighing whether to spend a sprint on a service that waits for each finished recording, pulls it down and copies it to company storage. Her app uses the Zoom Video SDK, and its BYOS (Bring Your Own Storage) feature has Zoom save cloud recordings directly to her Amazon S3 bucket.

The Video SDK skill in the partner-built Zoom plugin (anthropics/knowledge-work-plugins) names three key benefits. Download bandwidth costs are zero. Storage happens directly during recording. Setup is config-only, with no webhook or download code needed. On the skill's account, then, Elena would not have to write that service. She would need a Video SDK account with the Cloud Recording add-on, included in Universal Credit, and an AWS S3 bucket.